How many past chats can go into one memory review? A developer of a library reference-desk agent asks because the busy branch logged 130 conversations, while a small branch logged only one.

With Dreams, a research-preview feature of Claude Managed Agents, a single dream takes 1 to 100 sessions. A session here is a past transcript of the agent's work. The IDs go in the `session_ids` array of the `sessions` input, as in this Python SDK entry:

```python
{"type": "sessions", "session_ids": [session_a, session_b]}
```

The small branch's lone conversation meets the minimum. The busy branch's 130 exceed the maximum, so the developer must choose at most 100 for that dream. Claude mines the chosen transcripts for patterns and insights and folds what it finds into the output memory store.